**My inventory of which Bundles apply in each Slack channel went stale, and nobody ran an attach or detach. How?**

*We track Claude Tag access in a spreadsheet and update it whenever our scripts run.*

Check whether any of those channels were shared with another workspace. In Claude Tag, sharing a channel with another workspace changes which Bundles apply there. A Bundle is a named set of access, such as connectors, repositories, plugins, credentials and domains, that Claude can use where it applies.

Your spreadsheet follows only API calls, so it misses that change. Treat sharing a channel as a trigger for reviewing that channel's Bundles, just as you would an attach or detach. The Claude Tag API itself is in beta and is available to Claude Enterprise organizations only.